Every afternoon a daycare worker has to decide whether the toddlers go to the playground or stay in. Temperature alone doesn't settle it, because on hazy days she also wants to know what the air is like.

The Tomorrow.io Weather MCP App, available in the Claude marketplace, includes an Air Quality Index (AQI) widget that shows current air quality alongside the weather. The listing describes this widget as "ideal for deciding whether to head outside," which is the question she faces. Because air quality and weather appear together, she sees both in one display inside her Claude conversation. The listing states that the widget uses real-time data and works for any location she names, and that Claude renders it automatically when she asks a question about air quality.